Setting up an organization comes before creating an Admin API key when the starting point is an individual Claude Console account. Take a solo developer who plans to query the Claude Code Analytics API, the Admin API endpoint for daily Claude Code metrics: the individual account has no ability to make that key. The first stop is Organization settings in the Claude Console, at `platform.claude.com/settings/organization`.